Every Monday, a group leader in plant genetics asks a chatbot to sum up what is known about her pathway. She gets a tidy paragraph, but nothing to act on, and it is stale once new results come off the bench. She wants a collaborator that keeps working on the question with her.

ToolUniverse is meant for that. It is an ecosystem for building AI scientists and AI agents for science. These work alongside researchers to generate hypotheses, turn them into executable research plans, run scientific tools, and continually update their analyses, rather than producing one-off summaries.

She can use it with Claude by installing the ToolUniverse desktop extension inside the Claude Desktop App, which gives Claude access to 600+ vetted scientific tools. Her Monday request can then become a request for hypotheses, a plan, and a revised analysis.